An answer drawn from a PDF can be laid out differently from the passage behind it. Asked about Amazon's 2023 revenue in the Claude Cookbook's Citations notebook (Python SDK, model `claude-sonnet-5-5`), Claude listed North America, International and AWS figures as three bullets, although the shareholder letter states them in a single sentence beginning "By segment". The bullets are Claude's phrasing and live in the content block's `text`. To display or search for the words as the PDF has them, read the field of the Claude API citation that quotes the document, `cited_text`.